**The verification step in the Claude Sonnet 5 coverage prompt is optional**

The coverage prompt for code review tells Claude Sonnet 5 to report every issue it finds and contains this line:

```text
Do not filter for importance or confidence at this stage - a separate verification step will do that.
```

The prompt remains usable when no such second step exists in the pipeline. Still, taking confidence filtering, the dropping of findings the model is unsure about, out of the step that finds bugs often helps.